**Q: Claude asked my Ruby client to run an MCP tool. What's the call in the `mcp` gem, and where do I find the output or a failure?**

Call `call_tool` on your connected `MCP::Client`, passing the name and input from Claude's tool request. The Ruby Model Context Protocol (MCP) client tutorial does it like this, where `tool_use` is the tool-use block from Claude's response:

```ruby
result = @mcp_client.call_tool(name: tool_use.name, arguments: tool_use.input)

is_error = result.dig("result", "isError") == true
tool_result_content = result.dig("result", "content")
```

Both values sit under the `"result"` key, so the tutorial reaches them with `dig` and string keys. `"isError"` is the error flag, compared with `true` to get a boolean, and `"content"` holds the tool's output.